**Sequence of events: a large XLSX import up to the address book comparison**

The tres-import-contacts skill belongs to the TRES Finance plugin for Claude Code, found in the anthropics/claude-plugins-community repository on GitHub. It turns a CSV or XLSX file of blockchain addresses and names into TRES address book entries. For a multi-sheet workbook with 50 or more rows, the run proceeds in this order.

**First, the session.** Claude calls `get_viewer` with no arguments, which confirms that the session is active and supplies the organization name. The skill's GraphQL calls all pass through the `execute` tool of the user-tres-finance MCP server.

**Second, the library.** XLSX parsing is done in Python with `openpyxl==3.1.5`. If the package is absent, the run stops and the user is shown this message:

> "openpyxl is not installed. Please run: `python3 -m venv .venv && .venv/bin/pip install openpyxl==3.1.5`"

**Third, the sheet.** Claude searches the workbook for a sheet called "Contacts", ignoring case, and uses the first sheet when none has that name. Rows made up entirely of `None` values or empty strings are discarded, as openpyxl sometimes picks up extra `None` rows at the bottom.

**Fourth, validation.** Rows are filtered and previewed, and the user is asked to confirm.

**Fifth, the comparison.** Because the import has at least 50 rows, Claude runs the `customAccountNameLabel` query with `limit` and `offset` arguments, paging 500 at a time. Each result carries `originalIdentifier`, `labelValue` and `tags`, and the response includes `totalCount`. A dictionary keyed by `originalIdentifier.lower()` separates new contacts from updates to existing ones. Claude presents that split before importing and, if there are updates, lists a few as old name → new name.